A hosting reseller would like to charge a flat fee whenever an agent untangles a customer's broken deployment from the command line. The owner has no idea whether one such job costs cents or dollars.

One reference point is Anthropic's Terminal-Bench 3 runs on Claude Managed Agents, from August 27 to 28, 2026, at `high` effort. Claude Opus 4.7, Claude Opus 4.8, and Claude Opus 5 each spent $8 to $15 USD per task on that 74-task terminal-agent benchmark. The figures are what a customer would pay at list prices, recalculated request by request from usage records with the 5-minute prompt cache lifetime.

The fee should also allow for attempts that get cut short: Claude Opus 4.7 hit its output cap on 11 of its 148 attempts. The range describes benchmark tasks, so the reseller still needs to price a sample of real deployment jobs.